**Q: What did Anthropic actually announce for finance teams in its "Cowork and plugins for finance" post?**

Anthropic announced four Cowork updates aimed at financial services. First, Claude now works across Excel and PowerPoint, carrying context between the two apps. Second, there are five new Anthropic-built finance plugins, each bringing the domain expertise and workflow patterns of a finance function. Third, two new MCP connectors, one for FactSet and one for MSCI, give Claude direct access to those institutional data platforms. Fourth, two partners, LSEG and S&P Global, created plugins of their own. Anthropic presented these as part of a wider set of Cowork updates meant to let teams across the enterprise mold Claude to how they want to work.